**How do I show streamed text and a "using tool" status in one display with the Claude Agent SDK?**

Keep one boolean, `in_tool` in Python or `inTool` in TypeScript, with partial messages enabled. When a `content_block_start` event opens a `tool_use` block, print a status like `[Using Read...]` and set the flag. Write `text_delta` text only while the flag is false. On `content_block_stop`, print "done" and clear the flag if it was set. In TypeScript:

```typescript
import { query } from "@anthropic-ai/claude-agent-sdk";

let inTool = false;

for await (const message of query({
  prompt: "Find all TODO comments in the codebase",
  options: {
    includePartialMessages: true,
    allowedTools: ["Read", "Bash", "Grep"]
  }
})) {
  if (message.type === "stream_event") {
    const event = message.event;
    if (event.type === "content_block_start") {
      if (event.content_block.type === "tool_use") {
        process.stdout.write(`\n[Using ${event.content_block.name}...]`);
        inTool = true;
      }
    } else if (event.type === "content_block_delta") {
      if (event.delta.type === "text_delta" && !inTool) {
        process.stdout.write(event.delta.text);
      }
    } else if (event.type === "content_block_stop") {
      if (inTool) {
        console.log(" done");
        inTool = false;
      }
    }
  }
}
```